An expense with no receipt, a transaction with no category or a charge that looks like a duplicate needs someone who knows the business to explain it. During a month-end close, Claude marks these three kinds of items and the owner says what each one is. A short reply is enough, such as identifying a Coastline charge as packaging under cost of goods, after which Claude revises the spreadsheet. This exchange is part of /close-month, a skill in the Claude for Small Business plugin.